Telling a temporary hiccup from a real ending in a Claude Managed Agents session comes down to which beta webhook arrives. A session that is retrying by itself after a transient error sends `session.status_rescheduled`. One that was archived, or that failed unrecoverably, sends `session.status_terminated`. Neither covers edits or evaluations: a new name or configuration produces `session.updated`, and finishing outcome evaluation for a single iteration produces `session.outcome_evaluation_ended`.